**Q: On Vertex, the computer-use-best-practices demo suddenly dropped most of my screenshot history mid-run. What would cause that?**

A likely cause is the demo's request-size guard. Vertex and Bedrock impose a request-body size cap that the first-party API does not, so the computer-use-best-practices demo (anthropics/claude-quickstarts) enforces a conservative threshold of its own: 18 MB on Vertex and 11 MB on Bedrock. The check sits inside the image pruner, the component that replaces old screenshots with placeholders. If the serialized message list exceeds the cap, the pruner force-prunes down to `cfg.image_prune_min` images. It also resets the interval cycle, the pattern in which the number of kept images steps up and then drops back, so that subsequent turns start small.